The Brave (AppleScript) extension for Claude provides ten tools for working with Brave Browser. In the order its marketplace listing gives them, they are `open_url`, `get_current_tab`, `list_tabs`, `close_tab`, `switch_to_tab`, `reload_tab`, `go_back`, `go_forward`, `execute_javascript` and `get_page_content`. The extension uses Brave's AppleScript API to control the browser.